Limited-time promotions on Claude plans are something Anthropic runs occasionally. When one is available, it is typically announced through Anthropic's official channels. Following the official social media accounts or signing up for the newsletter is the recommended way to be notified. These promotions are not standing discounts, and none can be had upon request.